Re-running setup, editing the file by hand, and telling a skill to record a new position are the three ways to update a practice profile in Anthropic's Claude for Legal employment plugin. The profile is the plugin's `CLAUDE.md` configuration file. A user learns that a change is worth making from the skills themselves, because in `employment-legal` a skill says so when its output relied on a default that should be tuned.